An onboarding bot for an open-source project occasionally needs a code-hosting server's tools, but most newcomers ask questions that need none of them. The developer wants that server's whole toolset out of ordinary requests without disconnecting it.

The Claude API's MCP connector can defer an MCP server's toolset with this setting:

```text
default_config: {defer_loading: true}
```

Deferred definitions load only when needed. When Anthropic tested this with a public GitHub MCP server on an earlier Claude model, it cut the run cost at the same accuracy.

The setting has a companion that should not be skipped: a tool search tool in the request. In the same test, with the toolset deferred and no tool search tool present, no run called the server's tools. The onboarding bot's requests should therefore carry both the deferred toolset and tool search.